The author of a desktop note-taking app opens his own connection to a Model Context Protocol (MCP) server. He has a growing file of hand-written functions that copy tool definitions, prompt messages and resources into the shapes that the Claude API expects, and he is tired of maintaining it.

The Anthropic SDK ships client-side MCP helpers for this job. They are functions that convert between MCP types and Claude API types, meant for developers who manage the MCP client connection themselves. He keeps using the MCP SDK for his language, such as the TypeScript MCP SDK, alongside the Anthropic SDK, and the helpers replace his manual conversion code.

In TypeScript, `mcpTools` converts tools, `mcpMessages` converts prompt messages, `mcpResourceToContent` produces a content block, and `mcpResourceToFile` produces a file object for upload.